Claude Code handles routine development tasks in addition to writing code. You can ask it to stage and commit changes to git, run tests and manage dependencies. Handing these jobs to Claude means you do not have to switch between your editor and terminal, and you can keep your attention on the bigger picture of the project.